**A user put text in project instructions instead of the chat box. Will our security server see it?**

It might not. Inference hooks, for Claude Enterprise organizations, govern the inference requests behind a user's conversation or session and send them to your AI security server for an allow or deny verdict. Content supplied outside a message might not be inspected. That group includes saved preferences, project instructions, project documents and selected code.

Two other things are excluded outright: system prompts and tool definitions are never part of what is sent. In prompt and tool call frames, your server can see message text, tool calls with their results, and text extracted from attachments.